Detecting that a requested Glean document is missing, or hidden from the caller, means checking that document's own entry for an `error` string such as "Document not found". A successful entry has no enclosing layer, so fields like `content` are read straight from it. Lookup uses the same id or url that was sent in the request:

```bash
jq -r '.documents["12345"] |
      if .error then "ERROR: \(.error)"
      else .content.fullTextList | join("\n")
      end'
```

The keyed object being read here is `documents`, returned by `/rest/api/v1/getdocuments`, which the enterprise-search skill in anthropics/claude-tag-plugins calls.